Sofia opened two Claude Code sessions in the same repository folder, one for a bug fix and one for a refactor. Both edited the same file and tangled their changes. Her workaround was to duplicate the folder by hand and delete the copies later, when she remembered.

Worktrees are the intended answer. A worktree gives each session a separate git checkout, so parallel sessions each edit their own copy of the files. With worktrees in Claude Code, Sofia can start Claude in an isolated checkout, control what gets copied into it, and clean up afterward, which covers each step she was doing manually.

They are meant for sessions she runs herself, like these two, and subagents she spawns can each get one too. Agent teams, which are experimental and disabled by default, don't isolate teammates in worktrees.